**Clinical Trial Forecast: which fields a web-built record fills**

Clinical Trial Forecast, a skill in Anthropic's anthropics/life-sciences repository, limits what Claude may write into a trial record built from web search. Only fields that a search result states are filled. The registry's own page text comes first when a result shows it, followed by the sponsor's releases and publications. Values are copied as given. Every remaining field is left as one of these two empty values:

```
null
[]
```

Such records are built only when a run has no registry connector and no web fetch but may use web search.